**Q: New to this. Why can't my Claude Code plugin marketplace be called `builtin` or `synced`?**

Claude Code already uses those names for plugins that don't come from any marketplace, so a marketplace can't take them. There are four:

- `inline` is for plugins loaded with `--plugin-dir`.
- `builtin` is for built-in plugins.
- `skills-dir` is for plugins auto-loaded from `.claude/skills/`.
- `synced` is for plugins synced from your claude.ai account.

The name `claude-plugin-test` is reserved too. Pick a `name` outside this list in `marketplace.json`, the file that defines your marketplace, and keep in mind that Claude Code also reserves other names, including the official marketplace names.